`IZoomVideoSDKDelegate` is the interface a Windows app implements to receive Zoom Video SDK callbacks. The Zoom plugin's guide describes two ways an implementation goes wrong: missing pure virtual methods cause a compile error, and a wrong method signature means the callback is not called. Methods the app doesn't need are implemented as empty.

```cpp
class TestDelegate : public IZoomVideoSDKDelegate {
public:
    void onSessionJoin() override {
        std::cout << "*** onSessionJoin fired! ***" << std::endl;
        g_joined = true;
    }

    // ... implement all other methods as empty
};
```